The Rivet versioning and compatibility reference, part of the rivet-sdk skill in the Zoom plugin for Claude, names four compatibility risks for an upgrade of `@zoom/rivet`. Module and auth behavior can drift across versions. Type aliases or endpoint wrapper signatures can change. Event payloads for webhook types can differ in shape. Finally, receiver behavior can change in Node runtime or Lambda environments. The plugin is partner-built and published in anthropics/knowledge-work-plugins.